A classroom activity can run too fast or too slow, and students may respond in unexpected ways. An educator planning one with AI prepares by giving the room layout, class size, time limit and learning goals, then settling logistics, asking the AI to predict student responses, and writing instructions, timings and personal facilitation notes. Last come a clarity test, a look at accessibility and learning styles, and contingency plans. Claude Academy's AI Fluency for Educators course presents this as Option 3, Interactive In-Class Exercise.